# Troubleshooting rejected Enterprise Managed Auth token requests

Enterprise Managed Auth signs Claude Team and Enterprise users in to a connector by sending your authorization server an identity assertion, a signed JWT issued by Claude or by the customer's identity provider. Your server applies ten ordered checks each time: Issuer, Keys, Signature, Type, Audience, Client, Subject, Time, Replay and Resource. The error code narrows the search, because `invalid_target` belongs to a failed `resource` parameter and `invalid_grant` covers the rest.

## Identity provider sign-ins broke after a client authentication change

The customer's identity provider writes the `client_id` claim, and it has to agree with the client ID that Claude presents to you. Turning `private_key_jwt` on or off can alter that ID, and sign-ins stay broken until administrators update their side. Put the ID in your setup documentation and warn administrators before such a change.

## A Claude-issued assertion carries a bare origin as `resource`

Claude normally takes this claim from the MCP server's Protected Resource Metadata. It substitutes the origin of the server's URL if the metadata was unreachable, if the value includes a query, or if it points at another server. An origin you don't publish won't pass the Resource check, so look for those three causes.

## An identity provider's `resource` doesn't match

Identity providers may send an array, or whatever an administrator typed. Every value must fully match a `resource` published by one of your MCP servers, with staging servers counting. Document the correct value, and give notice before you begin enforcing the claim.

## `invalid_target` on a request that looks right

The `resource` parameter (RFC 8707) must fully match a server named in the claim, or any of your servers when the claim is absent. Confirm that your comparison disregards a trailing slash, letter case in the host and a default port.